**I left `injection_location` out when creating my Managed Agents vault credential, figuring the default is headers only. That's the locked-down option, right?**

It isn't. In Claude Managed Agents (beta), a create request for an environment variable credential that omits `injection_location` turns on both locations, so the real secret can be swapped into request headers and request bodies. An update changes only the fields you send, so sending `header` alone leaves `body` as it was. Name both fields:

```json
{"header": true, "body": false}
```

Confirm beforehand that the service reads the key from a header. Also know the limit of this setting: code in the sandbox can still use the key against every host the credential allows.